**Our middleware tidies assistant messages before it returns tool results to Claude. What breaks if it touches the thinking blocks?**

The outcome in the Claude API depends on what the middleware does to the assistant message that made the tool call:

- Editing blocks, reordering them, or dropping some blocks from a run of thinking blocks returns a 400 error.
- Keeping `thinking` blocks while removing `redacted_thinking` blocks leaves the turn incomplete, which can return a 400 error.
- Removing every thinking block costs Claude that reasoning, even when no error comes back.

The last case is easy to overlook, since a successful request doesn't show that the reasoning survived. Have the middleware pass the message through unchanged, and Claude continues from its reasoning.